A recipe assistant tacks a line onto each new user message: "Remember, this cook has only 30 minutes." To keep the history tidy, a regex removes last turn's copy before adding a fresh one. After the team moves to a Claude model with preserved thinking, earlier reasoning stops verifying.

The Claude API runs a prefix check on every replayed `thinking` block, confirming that the conversation before it has not changed. A text block injected into a user turn and removed on the next request is such a change. Adding a block to an earlier turn after the fact is one too.

The diagnosis reports pattern `reminder_stripped`, `history_block_stripped` or `block_inserted`, with kind `blocks_removed` or `blocks_inserted`. Look in the code for regex strips of reminder tags and inject-then-strip helpers. Whatever reminder has been sent needs to stay in place in later requests.